A DevOps engineer at an e-learning company manages a dozen AWS accounts across several regions, all calling Claude on Amazon Bedrock. Asked to apply for the program that keeps customers' requests from being stored, she drafts a checklist with one row per account per region. The person allowed to accept terms is a colleague in another office.

The checklist can shrink. Access to zero data retention (ZDR) for end customers on Amazon Bedrock is requested once for each AWS account, with no repeat per region, at a time when the admin who can accept the terms is ready.

She can use the Amazon Bedrock console or the AWS CLI. The CLI fits her twice over: she has many accounts, and the admin is someone else, for whom the CLI route produces a link to send. It is also the fallback when the console doesn't show the program or the **Request access** button.